Running Claude Code natively on Windows is an option to consider when search is slow or incomplete under WSL. A native setup offers better file system performance than going through WSL, where disk reads across file systems are penalized and searches may find fewer matches than expected. It sits alongside two other fixes that keep you on WSL: writing more specific searches and moving the project to `/home/`.